`org:admin` is a privileged OAuth scope for the Claude API's organization-administration endpoints. A plain `ant auth login` with Anthropic's `ant` CLI does not request it, because privileged scopes are left out of the default scope set. Asking for it explicitly is also no guarantee: the server grants a privileged scope only if the role of the user who logs in actually has it.